Sign-in setup stalled at an airline-catering company. The network team opened outbound access to the identity provider's main address for the self-hosted Claude Managed Agents server behind its menu-planning agents, but the provider publishes its signing keys on a different hostname.

The server contacts two hosts for an issuer's signing keys. One is the host of `issuer_url` in the `auth.issuers` entry. The other is the `jwks_uri` host that the issuer's discovery document names. A network that limits outbound connections has to admit both, so the fix is a second rule for the `jwks_uri` host.

If the network team prefers no such rules, the entry can set `jwks_file` to the path of a JSON Web Key Set file. The server then reads the signing keys from that file and never contacts the issuer. `jwks_file` has no default.